A food-delivery company's platform team pushes its full Claude Tag configuration every hour and rebuilds a local cache whenever a timestamp moves. Most timestamps stay still between runs, yet the credentials look freshly modified every hour even though nobody touched them.

Both behaviors are expected in the Claude Tag API, the beta for Claude Enterprise organizations that manages Claude Tag in Slack. A request that alters nothing writes nothing. The exception is any request that includes a credential's secret: it always advances that credential's `updated_at`. The Java and PHP SDKs call the field `updatedAt`, and the C# and Go SDKs call it `UpdatedAt`.

Since the hourly push resends each secret for every Bundle credential (IDs starting with `apc_`), it moves the timestamp itself. Sending the secret only when its value really changes keeps `updated_at` useful as a cache signal.